**Q: We run a large workload on the Claude API and the standard limits don't match what we need. I thought the four tiers were the only options. Is that right?**

Not quite: custom rate limits exist as something you can ask about, and Anthropic's Sales team is the contact for them. The four levels you mention are usage tiers. A Claude API organization's rate limit ordinarily depends on its usage tier, which rises automatically from Tier 1 to Tier 4 as the organization reaches certain thresholds while using the API. An organization interested in custom rate limits should get in touch with Sales. To see which tier your organization holds today, check Settings > Limits.